A generic retry wrapper guards every outbound call in a parking app company's backend: on `503`, it resends the same request right away, forever. A developer now routes through it the job that updates which repositories and plugins Claude gets.

That job uses the Claude Tag API (beta, Claude Enterprise organizations only) to edit a Claude Tag Bundle's repository and plugin lists, and a blind resend is wrong for both. After a `503`, the API might already have stored part or all of a repositories change, or the plugins change.

The job needs its own sequence. It reads the list again to see what was stored. If the change is still needed, it retries with exponential backoff, which means waiting longer after each failure. It also caps the number of retries, because some causes of this `503` last.